`export TUNNEL_TOKEN=...` is a step to repeat, since the Docker Compose file for an MCP tunnel on Claude Platform (research preview) reads this tunnel token variable from the host environment with no default. Run it again in each fresh shell and after each reboot, ahead of your Compose commands. With programmatic access the value comes from a file in `mcp-tunnel/`:

```bash
export TUNNEL_TOKEN=$(sudo cat data/tunnel-token)
```

In the manual flow, use the token copied from the Claude Console.